Traditional email APIs were designed to push one-way notifications, according to one connector's listing in the Claude marketplace, while an agent that carries on a conversation has to read an incoming thread, make sense of it and answer in context, "just like a person would." That contrast is how the listing for AgentMail positions the product: as an email service built for two-way exchanges between an AI agent and whoever writes to it.